An employee at a logistics firm leaves a laptop on a train, and the identity administrator wants Claude's access to that person's mailbox cut off quickly. The firm uses the local Microsoft 365 connector, which Claude Desktop on 3P runs on each device.

The entry's `continuousAccessEvaluation` field decides the speed. At `enabled`, the default, the connector requests Continuous Access Evaluation-capable Microsoft Graph tokens. They live up to about 28 hours, yet they stop working within minutes once an administrator revokes the user's sessions or disables the account in Entra. If the tenant enforces an IP named-location or Global Secure Access compliant-network Conditional Access policy, the tokens also stop working when used from outside that network. This needs Claude Desktop 1.49585.0 or later, because earlier versions ignore the field and request standard one-hour tokens.